**Q: Half my grid of Claude tiers and effort levels is still blank, and my manager asks whether the cost search is finished. Must every cell be run?**

Blank cells are fine. The eval-driven model × effort search ends when two checks are both satisfied. First, no unprobed cell projects under c*, the cost of the incumbent (the latest promoted cell that cleared your quality floor). Second, the extension trigger is quiet. That trigger fires when the top row's low-effort cell failed and the row's passing cells price near the above-grid frontier tier, and it calls for probing that tier's low-effort cell before you stop. With both checks met, report the incumbent as the answer. If either one isn't met, there is still a probe to run.